**`use anthropic::{...}` and `use serde_json::{Value, json}` for raw schemas**

These two `use` statements cover a raw-schema structured outputs program in the Claude Rust SDK. The first brings in `Client` and five items from `types::messages`: `JsonOutputFormat`, `MessageCreateParams`, `MessageParam`, `Model` and `OutputConfig`. The second supplies `json`, the macro for writing the schema, and `Value`, the type for generic JSON. The program can run under `#[tokio::main]` and return `anthropic::Result<()>`.

```rust
use anthropic::{
    Client,
    types::messages::{JsonOutputFormat, MessageCreateParams, MessageParam, Model, OutputConfig},
};
use serde_json::{Value, json};
```